An open-source maintainer worries that parallel agents will port the same idiom in different ways across her library. The Claude Code Migration Kit answers with a rulebook, one of three artifacts that Step 1 builds in parallel and audits together. The other two are the dependency map and the gap inventory.

She copies `templates/RULEBOOK.md` to `migration/RULEBOOK.md` in the target repo. The rulebook holds every decision that a translator could make two ways, decided once, under a meta-rule: "if two agents could answer differently, it goes in the rulebook." She drafts it in a conversation with Claude. Agents then survey the codebase for facts such as "how many struct fields" or "how many uses tree-wide," and adversarial reviewers audit the rulebook, each covering one mistake class.